A developer whose agent makes only quick tool calls has a simpler setup in an ordinary Claude Managed Agents session, leaving the async tools beta turned off. That beta is what allows an agent to carry on during long calls. A developer who writes and operates the tool loop in their own code should turn to the Messages API, which has its own async tools, instead of using the Managed Agents feature.